A freelance developer routes his Claude Code traffic through a client's proxy. Remote Control used to start without trouble in that setup. After updating Claude Code he gets "Remote Control is only available when using Claude via api.anthropic.com.", which puzzles him because he is signed in with his claude.ai account.

The sign-in isn't what decides this. When `ANTHROPIC_BASE_URL` points at a host other than `api.anthropic.com`, such as an LLM gateway or a proxy, Remote Control is blocked even with a claude.ai sign-in, because the session no longer talks to the Anthropic API directly.

His update explains the timing: before v2.1.196, a custom base URL didn't block Remote Control. To use it now, he can unset `ANTHROPIC_BASE_URL` and restart the session, or start Remote Control from a session that reaches the Anthropic API directly.